To fetch the latest activity event in a Claude organization, run this cURL command with a key stored in `ANTHROPIC_COMPLIANCE_ACCESS_KEY`:

```bash
curl --fail-with-body -sS \
  "https://api.anthropic.com/v1/compliance/activities?limit=1" \
  -H "x-api-key: $ANTHROPIC_COMPLIANCE_ACCESS_KEY" \
  -H "anthropic-version: 2026-10-21"
```

The key needs the scope `read:compliance_activities`, and any key that has this scope is allowed to make the request. The endpoint being called, `GET /v1/compliance/activities`, is the Activity Feed of Anthropic's Compliance API.